**Q: First time using Anthropic's bio-research plugin. What will the Optimization Function Selection skill ask me at the start?**

Phase 1, Project Categorization (5 minutes), tells Claude to determine your project type with three questions:

1. What is the primary goal? The options are A, understand how biology works; B, enable new experiments or capabilities; C, solve a practical problem; or D, something else.
2. What would success look like in 3-5 years? You answer in 1-2 sentences.
3. Who cares if this succeeds? The choices are academic researchers in the subfield, the broader scientific community, clinicians or practitioners, industry, the general public or specific communities, or all of these.

The skill then directs Claude to use your answers to help identify the right optimization function, meaning the metrics for evaluating the project.